`extra_headers` and `default_headers` are the two ways to send the `anthropic-workspace-id` header from the Claude Python SDK. That header names a workspace and is required on Claude API requests made with an organization-scoped key. `extra_headers` applies to a single call, while `default_headers` covers every request from a client.

```python
client = Anthropic()

message = client.messages.create(
    model="claude-opus-5-6",
    max_tokens=1024,
    messages=[{"role": "user", "content": "Hello, Claude"}],
    extra_headers={"anthropic-workspace-id": "wrkspc_01AbCdEfGhJkLmNpQrStUvWx"},
)

workspace_client = Anthropic(
    default_headers={"anthropic-workspace-id": "wrkspc_01AbCdEfGhJkLmNpQrStUvWx"},
)
```